**My `match` block is written. What else belongs in a Workload Identity Federation rule for an EKS workload calling Claude?**

Six more fields sit alongside `match`:

- `name` labels the rule.
- `issuer_id` points at the federation issuer registered for the cluster (`fdis_...`).
- `target` names the Anthropic service account that matching tokens map to.
- `workspace_id` identifies the workspace (`wrkspc_...`).
- `oauth_scope` sets the scope, for example `"workspace:developer"`.
- `token_lifetime_seconds` sets the token lifetime in seconds, for example 3600.

Shown without the `match` block, they look like this:

```json
{
  "name": "prod-inference",
  "issuer_id": "fdis_...",
  "target": { "type": "service_account", "service_account_id": "svac_..." },
  "workspace_id": "wrkspc_...",
  "oauth_scope": "workspace:developer",
  "token_lifetime_seconds": 3600
}
```

Use the same values in the Claude Console's **Connect workload** wizard or through the Admin API.